**Q: TS agent, `toolRunner`. Shortest way to mark tool results for caching?**

Mutate them in place. In the Claude TypeScript SDK's tool runner (beta), await `runner.generateToolResponse()` on turns where `message.stop_reason === "tool_use"`. Verify that the returned `content` isn't a string, then set `cache_control` on each `tool_result` block to enable prompt caching for it.

```typescript
for await (const message of runner) {
  const result =
    message.stop_reason === "tool_use" ? await runner.generateToolResponse() : null;

  if (result && typeof result.content !== "string") {
    for (const block of result.content) {
      if (block.type === "tool_result") {
        block.cache_control = { type: "ephemeral" };
      }
    }
  }
}
```

You don't need a `pushMessages` call afterward. The runner appends the assistant message and the mutated tool response by itself. Create `runner` with `client.beta.messages.toolRunner(...)`.